The subagent pass-rate gap in Anthropic's 134-task coding benchmark (Claude Managed Agents, October 2026) is how far Claude Opus 5.5 with Claude Haiku 5.5 subagents and a delegation prompt trailed Claude Opus 5.5 alone at `medium`. The reported value is 4.2 percentage points. Repeating that configuration's part of the run that held most voided attempts, those whose steps the safety checks could not be confirmed to have seen, gave 3.6 (1.0 to 6.3). Excluding safety-stopped and voided attempts on both sides gave 1.7 (4.4 fewer to 1.1 more). Evaluation rules thus account for part of the loss only.